During code review of a Java service that drafts auction-lot descriptions with Claude, the reviewer notices that the hand-written tracing setup names a place to send spans and nothing more. The author assumed that passing trace information along with outgoing requests was on by default.

That assumption fails for an `OpenTelemetrySdk` built in code: OpenTelemetry for Java registers no propagator in that case. A propagator is the component that writes trace context into request headers. The tracing setup for the Anthropic Java SDK therefore adds the W3C trace context propagator explicitly.

```java
OpenTelemetrySdk.builder()
    .setTracerProvider(tracerProvider)
    .setPropagators(ContextPropagators.create(W3CTraceContextPropagator.getInstance()))
    .buildAndRegisterGlobal();

var client = AnthropicOkHttpClient.fromEnv();
```

`tracerProvider` is the service's `SdkTracerProvider`. The `.setPropagators(...)` line is the one the review asks for, and the whole block runs before the first Claude call that should be traced.